Harvest weights from an apple orchard are already uploaded, and the farm's PHP app holds the resulting `$file`. What remains is putting the data at a known location for the agent's new session. Claude Managed Agents does this with a file mount, which pairs an uploaded file's ID with a path. In the PHP SDK, the pair is built by `BetaManagedAgentsFileResourceParams::with()` from the `Anthropic\Beta\Sessions` namespace and placed in the `resources` array when the session is created. The agent must already exist.

```php
use Anthropic\Beta\Sessions\BetaManagedAgentsFileResourceParams;

$session = $client->beta->sessions->create(
    agent: $agent->id,
    environmentID: $environment->id,
    asyncTools: ['type' => 'enabled'],
    resources: [
        BetaManagedAgentsFileResourceParams::with(
            fileID: $file->id,
            mountPath: '/data.csv',
        ),
    ],
);
```

This code needs PHP SDK 1.0.0+, since earlier versions require a `type:` argument on most `::with()` calls.